**I assumed Claude Code would refuse to launch if I passed `--advisor` a weaker model than my main one. It started fine, so is the advisor working?**

No. The advisor, a deprecated Claude Code feature that lets Claude consult a second model during a task, must rank at or above your main model. A lower rank isn't a launch error, though. When the model you pass to `--advisor` is able to act as an advisor but ranks below the main model, the session starts anyway, background session or not, and the main model runs without the advisor.

Take an Opus 5 main model launched this way:

```bash
claude --advisor sonnet
```

The session opens, but Opus 5 accepts only Fable or Opus 5 or later, so it gets no advisor.